**Handling `stop_reason === "max_tokens"` in the TypeScript MCP client**

`"max_tokens"` as the `stop_reason` of an Anthropic Messages API response marks a reply that was cut off at the request's `max_tokens` limit. In the TypeScript "Build an MCP client" tutorial for the Model Context Protocol (SDK 2.0.0 or higher), `processQuery` adds a notice to its `finalText` output and stops the query loop. That client sets the limit with `MAX_TOKENS = 10000` and uses `claude-haiku-5-5`.

```typescript
if (response.stop_reason === "max_tokens") {
  finalText.push("[Reply cut off at the max_tokens limit]");
  break;
}
```